To have `claude-opus-4-8` step in when Claude Fable 5.2 declines a request on policy grounds, a TypeScript developer changes three things in an ordinary Claude API call. The call moves to the beta namespace, gains a beta identifier, and names the backup model:

```typescript
const response = await client.beta.messages.create({
  model: "claude-fable-5-2",
  max_tokens: 16000,
  betas: ["server-side-fallback-2026-07-01"],
  fallbacks: [{ model: "claude-opus-4-8" }],
  messages,
});
```

This beta feature is called server-side refusal fallbacks, and its `fallbacks` parameter makes the API re-run the declined request inside that same call.